`ctx.mcpReq.signal` is the abort signal that a tool handler receives in v2 of the MCP (Model Context Protocol) TypeScript SDK. In the example server from Anthropic's mcp-builder skill, each handler passes it to the upstream helper `apiRequest`, which combines it with a 30-second timeout before handing it to `fetch`. The upstream request therefore aborts when the client cancels the call, or after 30 seconds.

```typescript
const raw = await apiRequest<unknown>("users/search", { q: query, limit, offset }, ctx.mcpReq.signal);

// in apiRequest, among the fetch options:
signal: AbortSignal.any([signal, AbortSignal.timeout(30_000)])
```